Lucía asked Claude to compile survey results, and the thread has been silent for a while. Her habit is to post "any update?", which everyone sees and which becomes another request. She'd like to know whether work is still under way before following up or restarting.

The Claude Tag command for this is `!status`, sent with no extra words:

```text
@Claude !status
```

Claude answers with a short note that only Lucía can see, and it never posts that answer for others in the conversation. Checking doesn't interrupt work in progress or count as a new request. With the note in hand, she can wait, follow up, or replace the session with `@Claude !restart`.

The `!status` command doesn't work in a Slack Connect channel, meaning one shared with another company.